**`*.<tunnel-domain>` in the server certificate's SAN**

`*.<tunnel-domain>` must appear in the Subject Alternative Name (SAN) of the server certificate for an MCP tunnel on Claude Platform (research preview). The manual flow supplies it through an extension file:

```bash
cat > data/tls.ext <<EOF
subjectAltName = DNS:${TUNNEL_DOMAIN},DNS:*.${TUNNEL_DOMAIN}
authorityKeyIdentifier = keyid,issuer
extendedKeyUsage = serverAuth
EOF
```

Apply the file at signing time with `-extfile data/tls.ext`. That option works on OpenSSL 1.1.x, while `-copy_extensions` exists only in OpenSSL 3.0 and later.